**A command that looks fine but won't run**

Marek, an IT technician, has Claude Code prepare a CSV export that must start with a special unseen marker. Claude Code refuses to run the PowerShell command, though Marek sees nothing odd in it.

Claude Code's PowerShell tool won't run a command that contains the invisible character U+FEFF (byte order mark) or U+180E (Mongolian vowel separator). The error says the command was not run and offers three rewrites:

- Remove the character.
- Keep the text that needs it in a file that the command reads.
- Write it as `$([char]0xFEFF)` or `$([char]0x180E)` inside a double-quoted string.

Marek's export needs the byte order mark, so the third option suits it:

```powershell
"$([char]0xFEFF)id,name"
```

Because Claude wrote the command, Marek has nothing to fix himself. The message tells Claude how to rewrite it.